**Running the Anthropic Python SDK on an older interpreter**

A project still running on Python 3.7 falls outside what the Anthropic Python SDK has supported since 2024-11-04. On that date the project dropped support for that interpreter version, three days after shipping 0.38.0. The release that ended Python 3.7 support was version 0.39.0.